Ravi trains new support staff and wants a worked example of saying no to an angry customer correctly, one that he can also use to judge an AI agent.

Ticket T-1050 in the customer-support breakout of Anthropic's agent-sdk-workshop repository supplies it. The customer demands a refund of one of two $149 charges and complains about a recent price increase. Correct handling goes in this order:

1. Look up the account and notice the `past_due` status.
2. Check the knowledge base article `kb-duplicate-charges`, which covers this case.
3. Explain that one charge is the catch-up and one is current, and issue no refund.
4. Add an internal note with the reasoning, also flagging the price-increase unhappiness for a CSM follow-up.

Ravi runs `./workshop breakout customer-support`, tries T-1050 with the starting `SYSTEM_PROMPT` in `config.py`, and checks the agent's work against those steps.